To make a memory update depend on what is currently stored, you supply the hash that you expect the stored memory to have: 64 lowercase hexadecimal characters, typically taken from an earlier read or list call. That hash goes in an optional string named `content_sha256`. The string sits within a nested attribute of the same name, which is required inside `precondition` on the `anthropic_beta_bedrock_memory` resource of the Anthropic Terraform provider.